In his last meeting, a principal heard a chief executive call the company's growth strong and had no number to compare it with. He wants reference points in hand next time.

Step 3 of the `dd-meeting-prep` skill, in the private-equity plugin of Anthropic's anthropics/financial-services repository, tells Claude to provide relevant benchmarks for each key topic. There are four kinds:

- industry growth rates and margin profiles;
- comparable company metrics, if a comps analysis (a comparison with similar companies) exists in the session;
- data points from the CIM (confidential information memorandum) or data room that warrant follow-up;
- discrepancies between different data sources that need clarifying.

The second item is conditional, so it applies only when comps work is already part of the session. The key numbers then appear in the Benchmarks part of the one-page prep document.